**Q: Our team would love to see an official Model Context Protocol SDK for another language. Who evaluates that kind of proposal, and can they approve it on their own?**

Proposals to add a new official MCP SDK are evaluated by the MCP SDK Working Group, which has the roster of official SDKs in its scope. The group cannot finalize the decision alone. Adding an official SDK requires working group consensus first, followed by Core Maintainer approval.

Retirement follows the same path. A proposal to retire an existing official MCP SDK is evaluated by the SDK Working Group and needs both its consensus and the subsequent approval of the Core Maintainers.